**`is_error` on a Claude API `tool_result`**

`is_error` is an optional field that marks a `tool_result` block as reporting a problem. Set it to `true` when a client tool failed or when the call itself was invalid:

```json
{
  "type": "tool_result",
  "tool_use_id": "toolu_01A09q90qw90lq917835lq9",
  "content": "ConnectionError: the weather service API is not available (HTTP 500)",
  "is_error": true
}
```

A failure never removes the need for a result. The replying `user` message holds one `tool_result` for each `tool_use` block in Claude's response, whether the tool worked or not.